When a podcast production company moved its database, someone appended the new address to the end of the connection URL and left the old one in place. Now the team is upgrading self-hosted Claude Managed Agents, which writes their show notes, and the URL names two hosts:

```text
postgresql://cma@old-db.example.com:5432/cma?host=new-db.example.com
```

The server won't start with this string, whatever release the upgrade begins from. The query, meaning everything after the `?`, can't give a user, password, host, port or database that differs from the one elsewhere in the URL.

The rule for resolving a conflict is to retain the value from the query and remove the other one. Here `new-db.example.com` stays and `old-db.example.com` is deleted:

```text
postgresql://cma@:5432/cma?host=new-db.example.com
```

The team then checks each of its other database URLs for the same kind of mismatch.